Sofia asked for a 9:00 weekday run in Los Angeles, yet the reply lists times ending in `16:00:00Z`. She suspects she typed the wrong hour for her wine club's order report.

Nothing is wrong. In Claude Managed Agents (beta), the `schedule` object returned by Create Deployment (`POST /v1/deployments`) echoes `expression`, `timezone` and `type`, then adds two computed fields, `last_run_at` and `upcoming_runs_at`. In Anthropic's sample response they are UTC timestamps:

```json
"schedule": {
  "expression": "0 9 * * 1-5",
  "timezone": "America/Los_Angeles",
  "type": "cron",
  "last_run_at": "2026-03-16T16:00:09Z",
  "upcoming_runs_at": ["2026-03-17T16:00:00Z", "2026-03-18T16:00:00Z"]
}
```

On those dates, 16:00 UTC is the 9:00 Los Angeles slot. `upcoming_runs_at` holds up to 5 entries, and a small jitter means a run starts at or shortly after its listed time. `last_run_at` records when the latest scheduled run started. It is null until one completes, and manual runs do not update it.